**Members choose** is the starting install behavior for plugins that an administrator adds from a marketplace archive in Claude for Government. A marketplace archive is a single uploaded file holding several plugins, such as the downloaded ZIP of a repository that publishes a set of them. Under **Members choose**, a plugin is offered to members, who install it on their own in Claude Desktop. An administrator who prefers **Auto-install** sets it on the plugin's row on the **Plugins** card and saves.